A developer of an insurance quoting bot wants to record in a YAML config file exactly which revision of the company's pricing logic the bot runs. She needs to know where the identifier comes from and how to write it.

The pricing logic is a custom Agent Skill, an uploaded folder of instructions, scripts and resources used through the Claude API. The version ID to pin is available in two places: the response from creating a version, and the List Skill Versions API. With the Python SDK, the create response carries it as `id`:

```python
from anthropic.lib import files_from_dir

client = anthropic.Anthropic()

new_version = client.skills.versions.create(
    skill_id="skill_01AbCdEfGhIjKlMnOpQrStUv",
    files=files_from_dir("pricing_skill"),
)
print(new_version.id)
```

A version ID is always a string. In JSON or YAML it belongs in quotes, even when it looks numeric, as in `version: "skver_01AbCdEfGhIjKlMnOpQrStUv"`.